An engineer at a farm-equipment supplier connects his Rust client to a partner's MCP server for parts pricing. He worries that the partner might one day return data in a different shape than promised, and that his program would hand it to Claude unnoticed.

Tools in the Model Context Protocol can declare an `outputSchema`, a JSON Schema describing their result. The Rust client in the "Build an MCP client" tutorial (docs version 2026-07-28) compiles a validator for each tool that has one when it connects. Then, inside `process_query`, each successful result is checked before anything is forwarded to Claude:

```rust
self.validate_tool_output(name, &tool_result)?;
```

The line comes right after `session.call_tool(params).await` succeeds and before the `tool_result` payload is built. Calls that the server rejected never reach it; they go back to Claude as failed results instead.